# Troubleshooting: a rate-limit request ported to Claude Platform on AWS

**Situation:** A curl request to the Claude API's beta List Workspace Rate Limits endpoint worked at `api.anthropic.com`. It was then pointed at Claude Platform on AWS and no longer returns the workspace's limits.

Compare the request with the reference form for Claude Platform on AWS:

```bash
curl https://aws-external-anthropic.$AWS_REGION.api.aws/v1/organizations/workspaces/$WORKSPACE_ID/rate_limits \
    -H 'anthropic-version: 2026-10-21' \
    --aws-sigv4 "aws:amz:$AWS_REGION:aws-external-anthropic" \
    --user "$AWS_ACCESS_KEY_ID:$AWS_SECRET_ACCESS_KEY" \
    -H "x-amz-security-token: $AWS_SESSION_TOKEN" \
    -H "anthropic-workspace-id: $ANTHROPIC_AWS_WORKSPACE_ID"
```

**Is the API key header still there?** `Authorization: Bearer $ANTHROPIC_API_KEY` belongs to `api.anthropic.com`. The AWS request is signed instead with SigV4, the AWS request-signing scheme, which curl performs when given `--aws-sigv4` and `--user`.

**Is the signing string exact?** It reads `aws:amz:$AWS_REGION:aws-external-anthropic`. The service name at the end is `aws-external-anthropic`, the same text that begins the hostname.

**Where is the session token?** The `--user` option holds only the access key ID and the secret access key. The reference request carries the third AWS credential separately, in the header `x-amz-security-token: $AWS_SESSION_TOKEN`.

**Was the workspace header dropped as a duplicate?** The reference request has a workspace ID in two places, under two variable names. `$WORKSPACE_ID` is the path parameter, and `$ANTHROPIC_AWS_WORKSPACE_ID` is the value of the `anthropic-workspace-id` header. The `api.anthropic.com` request has no such header, so a direct copy lacks it.

**Does the response list fewer groups than expected?** Without `include_inherited=true`, the endpoint returns only groups and limiter types that have a workspace-level override, and it leaves out values inherited from the organization.